**Three values describe a defined outcome**

What an agent should produce, how many evaluation and revision cycles run before giving up, and how the result is graded are reported as three separate read-only values by the Anthropic Terraform provider. The first is the String `description`, the second the Number `max_iterations`, and the third the nested Attributes object `rubric`. Together they make up the `user_define_outcome` event under `items.initial_events` in the `anthropic_beta_deployments` data source.

```text
user_define_outcome
  description      (String)
  max_iterations   (Number)
  rubric           (Attributes)
```